`client.beta.deployments` manages beta Managed Agents deployments in the Anthropic TypeScript SDK. The `create` method posts to `/v1/deployments` and `list` gets the same path. The `retrieve` and `update` methods use GET and POST on `/v1/deployments/{deployment_id}`, and `archive` posts to `/v1/deployments/{deployment_id}/archive`. Of these five, only `list` returns something other than `BetaManagedAgentsDeployment`. Deployments have no delete method.

```
client.beta.deployments.create({ ...params }) -> BetaManagedAgentsDeployment
client.beta.deployments.list({ ...params }) -> BetaManagedAgentsDeploymentsPageCursor
client.beta.deployments.retrieve(deploymentID, { ...params }) -> BetaManagedAgentsDeployment
client.beta.deployments.update(deploymentID, { ...params }) -> BetaManagedAgentsDeployment
client.beta.deployments.archive(deploymentID, { ...params }) -> BetaManagedAgentsDeployment
```